Jonas is packaging a database helper as a Claude Code plugin called `my-plugin`. The plugin bundles an MCP server under the key `db`, and he wants a tool on it to be called automatically on certain events. His first draft names the server simply `db`.

That draft needs a correction. An MCP tool hook (`"type": "mcp_tool"`, which calls a tool on a configured MCP server) identifies its target through the `server` field. When the server comes bundled with a plugin, the field takes the scoped name `plugin:<plugin-name>:<server-name>`, and the bare server key is the wrong value. Jonas, whose own tool is named `check_schema`, writes:

```json
{
  "type": "mcp_tool",
  "server": "plugin:my-plugin:db",
  "tool": "check_schema"
}
```

The `tool` field stays the tool's name on that server.